A wrong rule delivered with confidence makes a worse study session than a rule that is skipped. On that reasoning, any rule Claude is not sure of should carry a flag, either `[UNCERTAIN]` or `[VERIFY]`, which tells the bar candidate to compare it with their prep course before depending on the practice question. The flagging requirement is part of the bar-prep-questions skill in the law-student plugin of Anthropic's claude-for-legal repository on GitHub.